**Q: Does Anthropic's Zero Trust guide for AI agents give a quick way to judge whether a security control is worth much?**

It offers a design test called "impossible, not tedious." For any control in the guide, you ask one question: "does this make the attack impossible, or just tedious?" A control that puts up a hard barrier passes, while one whose value comes from friction is treated as weak against an adversary able to work through tedious steps at scale. Anthropic states that this test informs every tier recommendation in its guide on Zero Trust for AI agents.